**`tmux -CC` for agent team split panes**

`tmux -CC`, run in iTerm2, is the suggested entrypoint into `tmux` for Claude Code agent teams in split-pane mode, where each teammate session gets its own pane. The suggestion comes with a caution: `tmux` has known limitations on certain operating systems, and it has traditionally worked best on macOS. Agent teams, in which a lead session coordinates teammates, are experimental.

```bash
tmux -CC
```